**I learn best by watching someone else do it. Does the "AI Fluency for K-12 Educators" course show an actual teacher working with AI on a lesson text?**

It has a worked demonstration. The Claude Academy course includes a 10-minute video titled "Creating high quality AI outputs." In it, Ms. Okafor, a 7th grade science teacher, uses AI to draft a differentiated informational text for a wide range of readers. She then applies her content expertise to evaluate and revise what the AI produced.

The video walks through the Description-Discernment loop: describing what you want, judging what comes back, and describing again. You see three things turn a generic AI draft into something that fits a real classroom, namely specific context, iterative feedback and pedagogical judgment.